**Rerun or check the network: unexplained Claude Code install failures on Windows**

Suppose the Claude Code Windows install script fails and the specific error involves neither a locked file nor TLS. Running the install command a second time is the whole remedy when the message was `Failed to download binary` or `Failed to get manifest`. Testing network connectivity, and fixing any problem the test turns up, is the remedy for `Failed to get latest version`. A specific error that returns after these steps should be reported.